**Decision guide: is the Clangd LSP plugin relevant to your project?**

Three questions settle whether Clangd LSP, a plugin from the Claude plugin marketplace, fits a given setup.

**Do you write C or C++ in Claude Code?** Those are the languages the plugin addresses. It brings clangd, the official LLVM/Clang language server, into Claude Code to supply intelligent assistance with C and C++ code. A language server is a program that analyzes code and passes its findings to another tool.

**Do you want what the listing offers?** The listing at claude.com/marketplace/plugins/clangd-lsp says that C/C++ projects get errors detected in real time, code completion, and formatting that is applied automatically. If any of these three would help your work, the plugin is a candidate.

**Can you install clangd on the machine?** The plugin depends on clangd being installed on your system, so this condition must be met. The package name differs by platform:

| Platform | Command |
|---|---|
| macOS | `brew install llvm` |
| Ubuntu/Debian | `apt install clangd` |
| Windows | `winget install LLVM.LLVM` |

Only the Ubuntu/Debian command contains the word clangd. The macOS command names the package `llvm`, and the Windows command names `LLVM.LLVM`.

If the answer to all three questions is yes, install clangd with the matching command and then add the Clangd LSP plugin to Claude Code.